**How to write down exit conditions for each lever**

A cost search for an app built on Claude, guided by an eval that holds quality equal or better, has a separate exit for every lever: prompt rounds, effort reductions, the model×effort walk and the overall search. The steps below spell out two of them, the walk and the prompt rounds, so that they can go into a search plan.

1. **Name the incumbent.** The incumbent is the best configuration so far, and every candidate is compared with it.

2. **Establish the noise band.** This is the run-to-run variation in eval results. A candidate wins only by exceeding it.

3. **State the exit for the walk.** A cell is one model at one effort level. After each probe, check whether any untested cell projects a cost under the incumbent's, and check whether the extension trigger, the signal for extending the walk, has fired. If no cell projects lower and the trigger is quiet, the walk has ended on its own and the incumbent stands as the result.

4. **Put the best prompt ideas first.** Prompt wins come in the first and second rounds, so the strongest hypotheses belong there.

5. **Count consecutive misses.** A variant that does not beat the incumbent beyond the noise band is a miss. Two misses back to back end prompt editing.

6. **Apply the cap.** Prompt work is limited to about 3-4 rounds. The limit is counted per model, not across the whole search.

These expectations reflect representative benchmark evals, so actual results should be re-measured on the app's own eval.